**Q: I've been treating Descrybe as a case law tool and going elsewhere for statutes and regulations. Is that necessary, or have I missed something?**

You have missed a capability. The Descrybe Connector, which the Descrybe Legal Engine plugin in the Claude marketplace provides for research in U.S. primary law, can search statutes and regulations as well as case law. Among its listed tools is `search_laws_and_rules`, which appears next to the case search tools `search_cases_by_concept` and `search_case_text`. Most of the listed tool names do refer to cases, but the listing's description explicitly includes the ability to "search statutes and regulations."